**I want my AI app to actually do things, like add a calendar event or update a record. Which part of MCP handles that?**

Use tools. In the Model Context Protocol (MCP), a tool is a function that the model calls based on what the user asked for, and the MCP server is what runs it. The work is split: the model makes the call, and execution happens on the server side.

Tools can write to databases, call external APIs, modify files, or trigger other logic. Typical examples are searching flights, sending messages, and creating calendar events, so both of your cases fit. Of the three server building blocks (tools, resources, and prompts), tools are the one the model controls.